`/v1/tunnels` on the Claude API is the path that new MCP tunnel integrations should call. Requests need two things: the beta header shown below, and a WIF token that carries the `workspace:manage_tunnels` scope.

```
anthropic-beta: mcp-tunnels-2026-06-22
```

It supersedes the deprecated Admin API endpoint Get Tunnel Certificate, which uses a different header value (`mcp-tunnels-2026-05-19`) and a different scope (`org:manage_tunnels`) and will be removed after a migration window.